**Q: If we use our own CA for a Claude Enterprise MCP tunnel, I assume the tunnel stack still needs a setup token and a route to `api.anthropic.com` to register it?**

It needs neither. When the tunnel uses your own certificates, a person adds the certificate authority (CA) in claude.ai. That person must hold the Owner or Primary Owner role. Because the CA gets added that way, the tunnel stack you deploy runs without a setup token and without access to `api.anthropic.com`.

One credential remains: the stack still needs a connect token. This holds whether you bring only your own CA or bring your own server certificate as well, since an Owner adds the CA under both options.